**Worked example: from Q1 transcripts to a standing themes brief in Claude Cowork**

Priya leads a sales team and wants product and marketing to see what customers raised during the first quarter of 2026. She follows the transcript theme extractor, a sales use case from Claude Academy for Claude Cowork that is estimated to take 10 minutes. Its output is a one-page themes brief in which customer comments are clustered into themes, counted and quoted.

Her folder, `Calls / 2026-Q1`, holds call transcripts for Northwind, Acme and Globex. She has added the Sales plugin, so she points Cowork at the folder and runs `/call-summary`. This voice-of-customer skill is built to read a batch of call transcripts and roll them up into named themes, with a count and quotes for each. The brief is written back into the Q1 folder.

Priya wants the next brief to land before planning starts, since that is when themes do the most good. She could open Scheduled in the Cowork sidebar, but she types the command into the prompt instead:

```
/schedule Every Monday at 9am, if a new quarter folder exists under Calls, run /call-summary on the previous quarter's folder and write the themes brief there. Include a section on what's new versus last quarter.
```

The scheduled task is now active and set for every Monday at 9:00 AM. When a new quarter's folder appears under `Calls`, Cowork runs `/call-summary` on the folder of the quarter just ended and writes the brief there, including a section on what has changed since the quarter before.